A territory rep covering the Midwest tells Claude to act on contacts who attended a webinar, and he would like the batch drawn from his own lists rather than the whole workspace. The contact-actions skill in the partner-built Common Room plugin begins in a way that suits him. Its first step, labeled Step 0: Load Context, has Claude fetch the `Me` object to get the user's segments, which are the groups of contacts the skill can filter on by membership. Claude then defaults the audience to "My Segments". The default holds unless the seller asks for a wider audience, so if the rep wants to reach attendees outside his segments, he has to request that broader scope himself.